`validate-plugins`, the CI action for Claude plugin marketplaces in anthropics/claude-plugins-community, is built in three layers. The canonical schema layer is step 20, which runs `claude plugin validate` and tracks upstream because the CLI is installed fresh each run. The security and policy layer is step 11, a set of invariants that is static by design. Per-plugin quality is covered by steps 30, 40 and 41, which use the same CLI. The step 11 invariants are intentionally stricter than the canonical schema and form the organization's policy floor.